**What does `/new-sdk-app` actually do? I saw it in a plugin list.**

`/new-sdk-app` is a slash command in the agent-sdk-dev plugin, also called the Agent SDK Development Plugin, which lives in Anthropic's claude-plugins-official GitHub repository. Its job is to create and set up a new Claude Agent SDK application, in either TypeScript or Python. The command accepts one optional argument, shown in its hint as `[project-name]`, so both of these invocations work:

```bash
/new-sdk-app my-project-name
```

```bash
/new-sdk-app
```

The command file is a set of instructions for Claude, which gathers your requirements, makes a setup plan and then builds the project.